The Ticket Tailor plugin for Claude is aimed at event organisers and gives them tools to interact with a Ticket Tailor box office account. According to its listing in the Claude marketplace, it "covers nearly every aspect of event ticketing." The listing describes that range as running from event creation and ticket issuing to the management of orders, discounts, products and more.